Runner reuse is the preferred path in `/claude-api hillclimb`, the flow that iterates on a Claude-powered app against a fixed eval. A suitable candidate is an existing runner or wrapper for the eval that already persists each case's transcript, `model`, `usage` and grade. The developer's codebase is searched for one first, and building something new is considered only after that search has been done.